Imagine a refused response that holds a short plan, then a tool call with its result, then two paragraphs of analysis. The model that picks up the turn can read the plan, because a tool result follows it. It can't read the two paragraphs, because no tool result comes after them. The Claude API applies this rule under Resumable Messages, a beta feature, whether the handoff came from a retry on another model or from server-side fallback. A content block of type `fallback` marks that handoff.